The page for an installed Claude plugin is its inventory: it lists the skills, commands, connectors and agents the plugin contains, sorted by kind. You reach it by opening the plugin from your plugins list at claude.ai/customize/plugins/yours. A plugin is a package that adds these components to Claude as one unit.